Endpoints of the Claude Tag API that arrived on December 3, 2026 work on the contents of an Access bundle. They read the bundle's GitHub repositories and its plugins, and they replace them. The endpoints were released in beta for Claude Enterprise organizations, with this beta header:

```
experimental-claude-tag-2026-10-21
```